**Q: Where do eval tests for a Claude Code plugin go, and what makes up one test?**

They go in a directory named `evals/` inside the plugin, and the collection is called the eval suite. Each test, or case, gets a subdirectory of its own. A case holds a prompt and one or more graders, the pass/fail checks that `claude plugin eval` applies to what Claude produced. Write the prompt as something a person using your plugin might really type, for example a request that one of the plugin's skills should handle. A one-case suite looks like this:

```text
my-plugin/
├── .claude-plugin/plugin.json
├── skills/...
└── evals/
    └── first-case/
        ├── prompt.md
        └── graders/
            └── criteria.md
```